**Q: For a pre-4.6 Claude model I planned to set both `budgetTokens` and `maxTokens` to 8000 in Java, so thinking can use everything. Allowed?**

No. On Claude models older than 4.6, the thinking budget (the fixed token count passed to `budgetTokens`) has to be strictly less than the request's `maxTokens`, so equal values break the rule. The budget also has a floor of 1024. Raise `maxTokens` or lower the budget:

```java
MessageCreateParams params = MessageCreateParams.builder()
    .model(modelId)  // a model older than 4.6
    .maxTokens(16000L)
    .thinking(ThinkingConfigEnabled.builder().budgetTokens(8000).build())
    .addUserMessage("Plan the order of these database migrations.")
    .build();
```

Here 8000 is above the 1024 minimum and under 16000. Keep this form for older models only: the budget is deprecated on Opus 4.6 and Sonnet 4.6, and Fable / Mythos 5/5.1/5.2, Opus 4.7+ and Sonnet 5+ return a 400 for it.